**Documenting several processes in one controls cycle with Claude Cowork**

*I've done Order-to-Cash in Cowork and have more processes to get through this cycle. What's the clean way to keep our template and style in play for all of them?*

Create a project from the parent Controls folder, the one that sits above individual process folders such as Controls / Order-to-Cash. With the project built on that parent folder, your risk and control matrix (RCM) template and your house style stay attached as you move from one process to the next. This setup is meant for cycles in which you document several processes with Claude Cowork.